Three minutes into a four-minute test run, the Claude API is briefly overloaded, the client's 2 default retries are used up within seconds, and the tool loop exits. Its `finally` block then stops the tests, so the work is lost. This chain is a risk for hand-written loops that use async tools on the Messages API, where the application runs the work while calls stay open with `status: "running"`. Giving the Anthropic SDK client more retries breaks the chain, for example with `max_retries=10`.